**Q: If one invoice shows up in both my accounting ledger and my payment processor, I assume the Small Business plugin's invoice-chase skill keeps the processor's copy. Correct?**

No, it keeps the ledger's copy. The invoice-chase skill in Anthropic's Small Business plugin tells Claude to pull from every connected accounts-receivable source first and deduplicate afterward, because the same invoice can appear in both the ledger and the processor. Duplicates are identified by matching customer plus amount plus date. When two records match, the skill prefers the ledger's version, on the grounds that the ledger is what the owner's books say.